Which field needs to change determines how a session is customized in the Claude Managed Agents beta. Tools and MCP servers are flexible: they can be overridden when the session is created, or replaced afterward on an `idle` session by passing `tools` and `mcp_servers` to `sessions.update()`. The model, system prompt and skills have no such later path. A session that should depart from its agent in `model`, `system` or `skills` has to be created with the `agent` form named `agent_with_overrides`.